# Good and Bad Examples in the Cookbook-Audit Style Guide

The style guide of the cookbook-audit skill in anthropics/claude-cookbooks teaches partly by pairing a good example with a bad one. Three of those pairs are compared here.

## Opening the notebook

The good introduction starts with a concrete pain: GitHub Actions workflows fail for many reasons, and manually triaging the failures wastes senior engineer time every week. Only after that does it present an AI observability agent as the solution. The bad introduction begins "In this notebook we will build a research agent" and goes on to list SDK mechanics, including how to use the `query()` function and set up a `ClaudeSDKClient`.

## Handling the API key

The guide prefers `dotenv`. The key is kept as `ANTHROPIC_API_KEY` in a `.env` file, and the notebook loads it before creating the client:

```python
import anthropic
import dotenv

dotenv.load_dotenv()

client = anthropic.Anthropic()
```

Two habits appear on the bad side. Writing `os.environ["ANTHROPIC_API_KEY"] = "YOUR_ANTHROPIC_API_KEY"` in a cell is labeled as teaching bad habits, and passing `api_key=os.getenv('ANTHROPIC_API_KEY')` to the client is labeled redundant.

## Closing the notebook

| | Good conclusion | Bad conclusion |
|---|---|---|
| Shape | A recap of what was covered, then numbered suggestions for real projects | One line: "We've demonstrated how the Claude Code SDK enables you to build sophisticated multi-agent systems" |
| Guide's view | Offered as the model to follow | Less emphasis on applying the lessons to the reader's specific context |

The rule behind this last pair is that a conclusion should map back to the learning objectives and point readers toward further readings, links or ideas.